Blocking a sensitivity label "in all its forms" in the Claude Office add-in takes two rules, because neither one covers the other's case. One keeps the add-in from running on the open document, and the other refuses the file as an attachment. Nothing is implied between statements in `access_policies`.

```json
[
  { "effect": "deny", "action": "addin.access",
    "resource": { "type": "open_file",
      "identifiers": [{ "type": "mip_label_guid", "equals": "<guid>" }] } },
  { "effect": "deny", "action": "file.upload",
    "resource": { "type": "uploaded_file",
      "identifiers": [{ "type": "mip_label_guid", "equals": "<guid>" }] } }
]
```